**Which choices am I locked into once a Claude Managed Agents session exists? Thinking about async tools and spend caps.**

Both of those are fixed at creation. The `async_tools` setting, which lets the agent keep working while its tool calls run, can't be changed after the session is created. A session budget can't be added later either.

The two are linked because async tools can add runtime and token costs. If you want a budget to limit those costs, put it in the same create request that sets `async_tools` to `{"type": "enabled"}`. Check the unit as you write it: the budget's amount is in cents, so "500" means $5. Claude Managed Agents is in beta, under the header `managed-agents-2026-04-01`.